# How a tool description reaches the model

Text written in a tool definition ends up in front of Claude as prompt text. Whenever a Claude API request includes the `tools` parameter, the API assembles a special system prompt from three inputs: the tool definitions, the tool configuration and whatever system prompt the developer supplied. It opens with "In this environment you have access to a set of tools you can use to answer the user's question." Formatting instructions come next, then the definitions in JSON Schema, then the developer's system prompt, and the tool configuration last.

For models that support tool definitions, such as `claude-opus-5-6`, a highly detailed `description` matters far more to tool performance than any other factor. It should state the tool's purpose, when to call it and when not to, the meaning and effect of each parameter, and any caveats or limitations. Three to four sentences is the minimum to aim for, and complex tools need more.

```json
{
  "name": "get_stock_price",
  "description": "Retrieves the current stock price for a given ticker symbol. The ticker symbol must be a valid symbol for a publicly traded company on a major US stock exchange like NYSE or NASDAQ. The tool will return the latest trade price in USD. It should be used when the user asks about the current or most recent price of a specific stock. It will not provide any other information about the stock or company.",
  "input_schema": {
    "type": "object",
    "properties": {
      "ticker": {
        "type": "string",
        "description": "The stock ticker symbol, e.g. AAPL for Apple Inc."
      }
    },
    "required": ["ticker"]
  }
}
```

Each sentence here has one job: purpose, valid input, return value, trigger and exclusion. The `ticker` parameter adds its own explanation with a sample value.

The optional `input_examples` field comes second to the description. It is worth considering when inputs are complex, nested or format-sensitive, and its examples are validated against the schema.